**Setting the smallest citable piece of text**

An application built on the Claude API may need citations that refer to units of its own choosing, not to sentences that were picked out automatically. Two things are needed for that: chunks of whatever size suits the material, and control over the minimum unit that Claude can cite. Both come from sending the material as a custom content document with citations enabled. This document type accepts developer-defined chunks, supplied as text blocks, with no fixed size.